The on-demand webinar "Ship Code Faster with Claude Code on Vertex AI", published on Anthropic's claude.com site, lists feature availability among the things viewers will learn. It aims to give clarity on feature availability between Claude Code and Google Cloud's Vertex AI. The stated reason is practical: developers should be able to "make architecture decisions without ambiguity" when they build with Claude Code on that platform.